Two colleagues at an accounting practice ask Claude for the same course from Anthropic's learning site. One sees a formatted panel with pictures inside the chat; the other gets plain text and a web address. They wonder whether something is broken.

Nothing is wrong. The Claude Academy connector, which brings Claude Academy (academy.claude.com) into Claude, displays items differently depending on the app. In apps that support it, an item appears as an interactive card that can be read in place, images included. On a course's card, picking a lesson usually opens that lesson right there, though not always. Apps without card support receive the item's text and a link instead. The colleague who saw only text is using one of those other apps, and can follow the link to view the item.